Someone troubleshooting a Zoom Meeting SDK web join timeout should find out which view of the SDK the app uses, and the identifier and delivery channel tell the views apart. `ZoomMtgEmbedded` from npm goes with Component View, while `ZoomMtg` from the CDN goes with Client View. These pairings come from the Meeting SDK web reference on timeouts and browser restrictions in the partner-built Zoom plugin for Claude, found in Anthropic's knowledge-work-plugins repository.